**Returning tool output from a self-hosted Managed Agents environment**

On a `self_hosted` environment in Managed Agents (beta, Claude API), the server does not execute sandbox-routed tools; that work belongs to the client. After running an agent-toolset tool, the client passes the output back to the session as an event. No other kind of environment accepts this event as valid. Its object is `BetaManagedAgentsUserToolResultEvent` and its type is `user.tool_result`, which is distinct from `user.custom_tool_result` in the list of session event types.